**Q: A Claude compliance activity shows `sso_restricted_to_scim_directory_members: true`. That means everyone outside the SCIM directory is locked out of that connection, owners included, correct?**

Owners are the exception. The field belongs to the `org_idp_connection_updated` activity in the Claude Compliance API feed (`GET /v1/compliance/activities`), which records changes to an identity provider connection's settings. It says whether, after the change, sign-in with the connection is limited to the people its SCIM directory lists as active, apart from primary owners and parent organization owners. With `true`, the limit applies, but it does not cover those two kinds of owner.

The boolean is optional and is set only when the activity's `action` is `sso_restricted_to_scim_directory_members_changed`. On updates with any other action it has no value, so don't read a missing value as `false`.